A dashboard that lists sessions on Claude Models on Google Cloud (Anthropic managed) with `GET /v1/sessions` can run under any predefined IAM role, including `roles/claude.viewer`, because all three hold `sessions.list`. If it later gains buttons that create or delete sessions, the Viewer role no longer suffices. Creating one with `POST /v1/sessions` calls for `sessions.create`, and `DELETE /v1/sessions/{session_id}` calls for `sessions.delete`. Among the predefined roles, just `roles/claude.user` and `roles/claude.admin` have those two permissions.